A policy researcher gets useful answers about long PDF studies from Claude on Amazon Bedrock, but then spends her afternoons scrolling through each study to find the passage behind every answer.

PDF processing on Amazon Bedrock can be combined with citations, a feature that allows Claude to reference specific parts of the document in its responses. The pairing is particularly useful for research, document analysis, and content extraction workflows, and it fits her need to trace an answer back to the study. Citations are a separate feature used together with PDF input. The PDF itself is sent in a `document` object, shown here in Python for the PDF part only:

```python
with open("./study.pdf", "rb") as f:
    file_bytes = f.read()

content = [
    {"document": {"format": "pdf", "name": "study", "source": {"bytes": file_bytes}}},
    {"text": "What does this study conclude?"},
]
```